Teams that create AWS resources without running the supplied CloudFormation or Terraform file can still set up customer-owned storage on Amazon S3 for Enterprise Frontier Safeguards (beta). The CloudFormation template serves as the blueprint, and all its settings must be reproduced, since the Claude Console's **Test setup** verifies some of them. Fill each `${…}` placeholder with your own value; the partition is `aws`. In the **Connect storage** dialog's **Create in AWS** step, the template downloads from **CloudFormation**, while the external ID and role ARNs appear under **Your own tooling**.